**Q: Is there a fallback model I can choose so the reasoning isn't lost after a refusal?**

No. None of the permitted fallback models can read the thinking blocks of the Claude model that refused, so the fallback model answers without that reasoning. Thinking blocks carry Claude's reasoning from earlier turns, and preserved thinking determines which ones a model can use. The loss is temporary: back on the model you originally asked for, Claude reads the thinking of both models. Keep sending the whole conversation, since a switch loses reasoning permanently only if your code removes it. One exception applies: a turn that holds a `fallback` block has its own rule about which blocks to leave out.